**If I pull my MCP servers from Claude Desktop into Claude Code, will they get renamed? I already have one in Claude Code with the same name and I'm curious what happens to it.**

An imported server keeps the name it had in Claude Desktop, as long as that name is made only of letters, numbers, hyphens, and underscores. A name with any other character gets reported and the server is skipped.

When the name is already taken by a server in Claude Code, the imported one receives a numerical suffix. A server called `server`, for example, comes in as `server_1`. After running `claude mcp add-from-claude-desktop` (macOS and Windows Subsystem for Linux only), use `claude mcp list` to see the names each server ended up with.